**Dynamic workflows and mid-run input**

A dynamic workflow in Claude Code, a script that orchestrates subagents in the background, does not accept user input while it is running. Only two things make a run pause by itself: a permission prompt from one of its agents, and a wait caused by hitting a usage limit. A single script therefore can't stop to ask for your approval partway through. When a task needs your sign-off between stages, split it up and run every stage as a separate workflow.